**Q: I'm new to Claude, and my team holds its calls on Webex. Is there anything I can add to Claude that works with those meetings?**

Yes. The Claude marketplace lists a plugin called Webex Meetings, at claude.com/marketplace/plugins/webex-meetings. Its listing sums it up in one line: "AI-powered workflows for Webex meetings." The page has an "Add to Claude" link, which opens in a new tab, for adding the plugin to Claude. The listing also names the plugin's three areas of meeting management, which are automated scheduling, transcript access and recaps, and it gives the names of eight tools, among them `webex-list-meetings` and `webex-create-meeting`.